A token validator may reject the v1.0 tokens that Entra issues when the app manifest lacks `accessTokenAcceptedVersion: 2`. With that setting, tokens carry v2.0 claims: `preferred_username`, `azp` and `iss = login.microsoftonline.com/<tid>/v2.0`. The remaining registration steps are to expose an API with Application ID URI `api://<guid>`, define a scope like `access_as_user`, give the same app delegated permission to that scope, and obtain tenant admin consent. Together these steps prepare an Entra app for the `entra_scope` key of the Claude Office add-in manifest.